Every morning, the coding helper inside a small studio's internal tool forgets how each developer likes things done, so the team pastes a preferences file into the first message. They want the agent to find and update those notes itself.

A memory store in Claude Managed Agents (beta) is a set of text documents that survives across sessions. Given an existing `store`, `agent` and `environment`, the Python SDK attaches it at session creation:

```python
session = client.beta.sessions.create(
    agent=agent.id,
    environment_id=environment.id,
    resources=[
        {
            "type": "memory_store",
            "memory_store_id": store.id,
            "access": "read_write",
            "instructions": "User preferences and project context. Check before starting any task.",
        }
    ],
)
```

`memory_store_id` takes the store's `memstore_...` ID, `access` lets the agent write as well as read, and `instructions` tells it how to use the store in this session. The agent needs the agent toolset enabled to work with the files.